So that no proposal leaves without approval, Claude is instructed to lay out its exact contents, recipient, due date and the commitments it places on the organization, among them the reporting load that comes with winning. Submission waits until a yes arrives, and it happens early enough to keep deadline-day portal traffic from becoming a risk. These steps are specified by grant-rfp-writer, a skill in the small-business plugin from Anthropic.